A DevOps contractor has cloned anthropics/financial-services and has one ticket left for the day: get the agent that checks LP statements running. She needs to know which settings it expects and which command starts the deployment.

The Statement Auditor managed-agent template needs two environment variables, `ANTHROPIC_API_KEY` and `NAV_MCP_URL`, exported before the deploy script runs with the slug `statement-auditor`:

```bash
export ANTHROPIC_API_KEY=sk-ant-...
export NAV_MCP_URL=...
../../scripts/deploy-managed-agent.sh statement-auditor
```

The relative path fits the template's directory, `managed-agent-cookbooks/statement-auditor`. The script uploads skills, creates leaf workers, and calls `POST /v1/agents` with the resolved config. For examples of the steering events that the template takes, she can open `steering-examples.json`, which ships with it.